Kenji has let Claude Code keep notes on his game engine project for months. Lately some saved notes seemed to go missing, with no message to explain it, and he suspected that the file listing them had grown too long.

That file is MEMORY.md, the memory index, and it has a read limit. Two releases changed how Claude Code handles the limit. Version 2.1.210 (July 14, 2026) made a memory write that leaves the index over its read limit produce an explicit error instead of silent truncation. Version 2.1.211 (July 15, 2026) improved the over-limit warning to measure only loaded content, excluding frontmatter and HTML comments.

On 2.1.211 or later, Kenji gets a clear signal when the index is too big. He shortens the entries themselves, because deleting frontmatter or HTML comments doesn't change what the warning measures.